**The RBACRolePermission object**

RBACRolePermission is the object that describes one permission of an RBAC (role-based access control) Role in the Claude API. The List RBAC Role Permissions endpoint, `GET /v1/organizations/rbac_roles/{rbac_role_id}/permissions`, available to Claude Enterprise organizations only, returns an array of these objects in its `data` field. Each has three fields: `type`, which is always `"rbac_role_permission"`; `action`, the action the permission grants on the resource; and `resource`, what the permission applies to.

```json
{
  "action": "chat",
  "resource": {
    "organization_id": "3c4f5e6d-7a8b-49c0-9d1e-2f3a4b5c6d7e",
    "type": "organization"
  },
  "type": "rbac_role_permission"
}
```